**Q: I bought Claude Ultra on my iPhone. I assume mobile subscriptions are left out of the monthly API credits, and I'd have to put a card on the developer platform anyway?**

Both assumptions are mistaken. Max, Ultra, and Team subscriptions are eligible for the monthly Claude Platform API credits whether you subscribed on the web, iOS, or Android. The claim itself, however, is done on claude.ai in a web browser, so open the site in a browser for that step. As for payment, you don't need to add a card on Claude Platform either to claim the credit or to use it.